# Worked Example: A DPA Review That Follows an Earlier Triage

Suppose a team using Anthropic's privacy-legal plugin (from anthropics/claude-for-legal) runs the dpa-review skill on a Data Processing Agreement (DPA) it is sending to a vendor. By the skill's reasoning, the team's aim here is to protect its own and its customers' data. Had a customer sent the DPA, the aim would have been to defend operational flexibility, and the same playbook would be read from the opposite row.

Before reviewing, the skill directs Claude to the outputs folder, whose path appears under `## Outputs` in the plugin's CLAUDE.md. The scan covers prior work on this counterparty or processing activity: `use-case-triage` results, `pia-generation` outputs (privacy impact assessments, which may flag mitigations the DPA must implement) and earlier `dpa-review` outputs.

Assume the scan finds a triage that rated the activity 🔴 and attached a condition. The review should honor that rating and condition or depart from them explicitly, and it must cite the triage. The skill supplies two templates:

> "Prior triage ([date]) rated this [risk level] and conditioned approval on [X]. This DPA review is consistent with that finding."

> "Prior triage ([date]) rated this [risk level]. This DPA review departs from that finding because [reason — new facts, different scope, contract term that changed the picture]."

Now assume a contract term makes the activity look lower in risk. The upstream severity acts as a floor under the cross-skill severity floor rule, found in `## Shared guardrails` of the same CLAUDE.md. The 🔴 cannot quietly become 🟢. A demotion has to be stated and explained, which in this case means using the second template and naming the term.